**Self-hosted sandbox: when it is the right pick**

A self-hosted sandbox runs an agent's tools on infrastructure you control, and in Claude Managed Agents (beta) it is the exception to the recommendation. Choose it only when the tools must run on such infrastructure, and use a cloud sandbox in every other case. Going self-hosted makes you responsible for isolation and hardening, and environment variable credentials are not available there.